**Q: I assumed that a Claude Managed Agents session with async tools falls under zero data retention and that its transcript disappears when the work finishes. Is that right?**

Neither assumption holds in general. Async tools in Claude Managed Agents, the beta feature that lets the agent work while tool calls run, are not eligible for zero data retention (ZDR). There is one exception: self-hosted Managed Agents under Legacy ZDR. As for transcripts, a session is a stateful resource, and its transcript persists until you delete it. Finishing the task doesn't remove it, so deleting transcripts you no longer want is a step you take yourself.